**Q: Our machines have 4K monitors. How much do we lose by shrinking screenshots to 720p for Claude computer use, and what are the alternatives?**

You lose significant detail, Anthropic warns in its May 13, 2026 guide "Best practices for computer and browser use with Claude". Its example is a 16px checkbox at 3840x2160 native, which becomes roughly 5px at 1280x720 and is therefore more difficult to hit.

For very high-resolution displays, the guide suggests considering Claude Opus 4.7, which has a higher resolution limit than previous models. On Claude 4.6 models, it suggests three other options: capture at a lower DPI, use display scaling to enlarge UI elements, or focus the screenshot on the relevant portion of the screen rather than the full display.